A recycling-questions helpline bot sends plain requests with no reasoning settings. Some responses show that the model thought before answering and others do not, and the developer suspects a misconfiguration.

This is expected on the Claude API. A request that sets no thinking option leaves thinking at the model's default, and the model may use it on only part of the traffic. In Anthropic's 20-issue triage job, Claude Sonnet 5.5 used thinking in 38% of requests. Claude Sonnet 5 used it in 41 of 121 requests with prompt caching off and 40 of 120 with caching on, nearly the same share. Claude Opus 5.5, at its default effort of `medium`, used thinking in 79% of requests on that job. These shares belong to one workload, so the helpline's code should handle responses of both kinds, and its developer should measure the share for the chosen model.